**Cost estimates for an eval of a Claude application**

A cost estimate for an eval says what it will cost to run a Claude application against the eval's input examples. Such an estimate should be grounded in at least one measured run. The reason is the size of the error otherwise: guesses about token counts are routinely off by 3-10×. When someone asks what the eval will cost, the figure given should therefore trace back to tokens observed in an actual run.